**Decision guide: meta-summarization or Summary Indexed Documents?**

The Claude Cookbook guide "Summarization with Claude" (August 7, 2024) presents two techniques for large amounts of text. Both create summaries with Claude, but they deliver different things.

**Choose meta-summarization when the summary is the deliverable.** The text is split into chunks, every chunk is summarized separately, and the chunk summaries are merged into one overall summary. It serves a single very long document, and it also serves a group of related documents, for instance several held for one client.

**Choose Summary Indexed Documents when you have a query to answer from a corpus.** This is an advanced form of Retrieval-Augmented Generation (RAG), the practice of retrieving relevant material and giving it to a model so that it can answer. It works at the level of whole documents. Its advantages over traditional RAG apply particularly when documents are large or when precise information retrieval is crucial.

The method has five steps:

1. Write a concise summary of every document in the corpus.
2. Confirm that all of the summaries fit in the model's context window.
3. Have a model rank how relevant each summary is to the query.
4. Optionally, rerank the top-K results, meaning the K highest-ranked ones.
5. Answer the query.

**Reasons to prefer it to traditional RAG.** The guide credits it with ranking documents for retrieval more efficiently while using less context. It also reports that the method outperforms other RAG methods by consistently placing the correct document first, a claim that is limited to specific tasks.

**Whether to add reranking.** Step 4 can be skipped. Add it when the top-K results need further refining and compressing, so that the model sees the most concise and relevant information.